**Q: Claude Tag keeps notes for our Slack workspace, so surely it brings those into group DMs, and whatever it learns in the DM goes back into them?**

It does neither. In a group DM, which is a Slack direct message among several people, Claude Tag keeps notes for that group DM and reads only those notes while working there. It doesn't read the workspace notes, and it doesn't add to them.

In practice, a detail that is recorded only in the workspace notes isn't part of Claude's memory in the group DM, so include it in your request if the task depends on it. Memory is one of the areas where a group DM differs from a channel.